**Anatomy of a `search_result` block, one key at a time**

The Claude API represents a passage retrieved from your own content as a `search_result` content block, so that Claude can cite it in an answer. Here is a complete specimen from a bicycle shop's repair notes:

```json
{
  "type": "search_result",
  "source": "kb://article-1234",
  "title": "Adjusting rim brakes",
  "content": [
    {"type": "text", "text": "Center the caliper before tightening the cable."}
  ],
  "citations": {"enabled": true},
  "cache_control": {"type": "ephemeral"}
}
```

The first four keys are mandatory.

- `type` is always the literal string `"search_result"`.
- `source` tells where the passage came from. The repair notes have no web address, and they don't need one: a URL works, and so does any other stable string, including an internal identifier like the one above.
- `title` is a string that describes the result.
- `content` is an array of text blocks. Every element has `type` set to `"text"` and a `text` string that is not empty. A photo of the brake caliper has no place here, since images and other media are unsupported inside this array.

The last two keys are optional.

- `citations` is an object with one boolean, `enabled`. Leaving it out means citations are off, because off is the default. An application that wants cited answers writes `{"enabled": true}` on each block. Mixing is not allowed: all search results within one request must use the same setting.
- `cache_control` is an object of cache control settings, and `{"type": "ephemeral"}` is an example value.